**Full method list for `external_keys`**

*I'm sketching a small internal tool around Anthropic's customer-managed encryption keys and want to know the surface area first. What can I call, and can I prototype it in the shell?*

The surface is small. The Admin API's resource for CMEK (customer-managed encryption key) external keys lives at `/v1/organizations/external_keys`, and the Python SDK exposes it as `client.beta.organization.external_keys` with two methods, `create` and `validate`.

Prototyping with `ant` is the catch: no CLI command is listed for external keys, although members, workspaces, API keys and other organization resources have one under `ant beta:organization`. Plan on an SDK or raw HTTP for this part. The Admin API is in every SDK in releases from August 26, 2026 on; in TypeScript the sub-resource is spelled `externalKeys`.